Two components can refuse a Claude API request on access grounds: the API's own access check and, rarely, the model server behind it. When the API lets a request through and the model server denies it anyway, the caller reads `Access to this model requires an access grant your request does not have.` in the error message. That response is an HTTP 403 Forbidden, the status whose error type is `permission_error`.